**Q: Since our Claude Enterprise org added its own encryption key, I can't start Claude Code sessions in the browser and PR reviews stopped. Can our owner just switch them back on?**

No, both are off in a Claude Enterprise organization with a customer-managed encryption key (CMEK). Members can't start new sessions in Claude Code on the web, even if an owner turns the product on. Code Review doesn't run on pull requests.

Claude Code Desktop works differently. It is off by default under CMEK, but an owner can turn it on for local sessions. The control is on the Claude Code page under **Organization settings** in claude.ai, at https://claude.ai/admin-settings/claude-code. Claude Code on the CLI is covered by your key, including message content.